Three jobs come up while building hooks for a Claude Code plugin: confirming that the hooks.json configuration is well formed, trying a hook on sample input before deploying it, and reviewing hook scripts for common issues. Anthropic's plugin-dev toolkit supplies one utility script per job, namely `validate-hook-schema.sh`, `test-hook.sh` and `hook-linter.sh`, in that order. The hook-development skill ships them as development tools in its `scripts/` directory.